To keep thread counts tidy, the developer of a live sports-commentary app created one small fixed pool and gave it to the Claude client for everything. Whenever a handful of viewers receive streamed commentary, the app's ordinary asynchronous requests sit waiting.

The Anthropic Java SDK uses two executors here. `completionExecutor` starts async requests, processes responses and runs chained callbacks. `streamHandlerExecutor` runs the handlers for async streams, and every such stream occupies one of its threads until the stream ends. When both settings point to the same bounded executor, meaning one with a capped thread count, a few open streams can hold every thread and delay all other async calls.

The two settings must not share that pool. The app can give `completionExecutor`, available in the latest SDK version, its own executor: `Executors.newVirtualThreadPerTaskExecutor()` on Java 21 or later, or `Executors.newCachedThreadPool()` on earlier versions.